A hobbyist building a recipe tool adds a script tag pointing at a public CDN so that his in-chat widget can load its client library, and the library never arrives. The `build-mcp-app` skill of the `mcp-server-dev` plugin (in anthropics/claude-plugins-official) explains the cause in its widget-templates reference: an MCP app widget runs in an iframe, and that iframe's Content Security Policy (CSP) blocks script imports from CDNs. For that reason every template in the reference inlines the `App` class from `@modelcontextprotocol/ext-apps` at build time instead of fetching it. His fix is to drop the CDN tag and let the library's code be written directly into the widget's own script, where the templates read it like this:

```html
<script type="module">
/*__EXT_APPS_BUNDLE__*/
const { App } = globalThis.ExtApps;
</script>
```

The comment is a placeholder that the server replaces with the library code.